**`betas`, `Betas`, `.addBeta()` and `.add_beta()` for Files features**

`betas` is where the Python, TypeScript, PHP and Ruby SDKs take the beta name of a Files API feature that is in beta. C# and Go call it `Betas`, Java uses `.addBeta()`, and Rust uses `.add_beta()`. These belong to the SDK's beta namespace for files, for example `client.beta.files` in Python or `client.Beta.Files` in Go, so the call is made there with the feature's beta passed in.